For its firmware repository, a smart-thermostat maker wants a strong model to direct the work while a cheaper one handles subtasks. The developer would like to start from a setup that has been measured.

Claude Managed Agents provides this through multiagent orchestration. Anthropic tested it October 21 to 23, 2026, on 134 repository coding tasks, using the `multiagent_20261001` type. Claude Opus 5.5 at `medium` effort was the orchestrator. The subagent was one predefined agent on Claude Haiku 5.5 at `medium`, with inline agents and dynamic workflows turned off.

The tools matter too. Every agent used two custom tools in place of the platform's built-in ones: a shell and a file editor, both run in each attempt's own sandbox. If the thermostat team uses built-in tools or turns on inline agents, its setup differs from the measured one and needs its own test.